Binder Gauntlet's template statement, the declared use case in Anthropic's anthropics/life-sciences repository, says that outputs "are computational predictions only". Before any sequence is ordered, expressed or tested, a protein scientist reviews every panel of binder designs. That review includes sequence searches against known proteins and a check with a structure predictor not used in the session. Binding is established only by the organisation's own assays or those of a contract laboratory, never by the model's scores.